**One afternoon in a shared memory store: a timeline**

Two Claude Managed Agents (beta) sessions run in separate self-hosted sandboxes, and both attach the same memory store. Each sandbox has an SDK `EnvironmentWorker`, the process that executes tool calls and reconciles the local copy of the store after tool calls, at most once per sync interval.

1. *Session A edits `notes.md`.* Its worker uploads the file at the next sync.
2. *Session B edits `notes.md` before it has synced.* B's `edit` call succeeds, so its agent has no reason to suspect a problem.
3. *B's worker syncs.* The file changed both locally and remotely, and the store wins. The worker overwrites B's local file with the store's version and logs a warning. No error reaches B's agent, which can re-read the file and apply its change again.
4. *Session A removes `draft.md`.* Under the default delete propagation, `"enabled"`, the file stays in the store for now.
5. *A later sync finds `draft.md` still missing.* Only then does the worker delete it from the store.

Steps 2 and 3 depend on how long a local copy stays stale. The interval defaults to 15 s and has a 5 s minimum. A shorter one narrows the stale window and sends more memory-store requests. Ten seconds is written `memory_sync_interval=10` in Python (seconds), `memorySyncIntervalMs: 10_000` in TypeScript (milliseconds) and `MemorySyncInterval: 10 * time.Second` in Go (a duration).

Step 5 depends on `memory_sync_deletions` (`memorySyncDeletions` in TypeScript, `MemorySyncDeletions` in Go). A Go worker that never sets the field gets the zero value, `environments.MemorySyncDeletionsEnabled`, and so performs the delete. Switching to `"log_only"` or `"disabled"` would keep `draft.md` in the store, while steps 1 to 3 would play out identically, because the option has no effect on uploads or downloads.